**Saw `event_start` and `event_delta` on a Managed Agents stream. No dot in the names, and they're missing from the event list. Bug?**

Neither is a bug. Claude Managed Agents names its events `{domain}.{action}`, as in `agent.message` or `session.status_idle`. The single exception is this pair, `event_start` and `event_delta`. They are the live-preview events, which deliver assistant text incrementally to a stream connection that opted in with `event_deltas[]`.

Both are stream-only. They never show up in the response of `GET /v1/sessions/{id}/events`, so polling or fetching history will not return them. For the final text, use the buffered `agent.message` event. If your event router splits type names on the dot, give these two types their own branch.